**No more browser tab for a draft Claude opened**

Tomás, a product manager, asked Claude Tag in Slack for a small docs fix, got a draft pull request back, and now reloads GitHub every hour to see whether the checks finished. He assumed Claude could only follow pull requests that teammates open.

Pull request subscriptions in Claude Tag work the same whether Claude or a person opened the pull request, so Claude can follow its own draft. With a subscription, CI results and review activity arrive as posts in the Slack thread. Tomás can add this to his request:

```text
Then subscribe to your own PR, and when CI finishes or a review arrives, post here and tag me if anything failed.
```

He then opens GitHub only to review the finished change. This works in channels where an admin has granted the repository.